A game studio uses Claude for in-game character dialogue and is building an internal dashboard over the files in its S3 bucket. The developer needs to know where each kind of file lands and where her team's replies to safety reviews belong.

On Claude Platform, a customer-owned bucket under Enterprise Frontier Safeguards (EFS, in beta) separates Transcripts and Safety Case files by key prefix:

| Prefix | Contents | Writer |
| --- | --- | --- |
| `transcripts/` | Transcripts | Anthropic |
| `review-cases/`, `review-summaries/`, `review-notices/` | Safety Case files | Anthropic |
| `review-responses/` | The team's responses | The studio's team |

The dashboard can read Transcripts from the first prefix and Safety Case files from the three review prefixes that Anthropic fills. Replies go under `review-responses/`. That prefix belongs to the customer: none of Anthropic's roles is able to write, alter, or delete a response stored there.